**I'm new to this and want Claude to be able to open documents from my app. How do I describe my own function so the API understands it?**

You define a custom tool. For the Claude API, that is a dict with three keys: `name`, `description`, and `input_schema`, which is a JSON Schema describing the arguments. A file-reading tool in Python can look like this:

```python
{
    "name": "read_file",
    "description": "Read the full content of a document by path.",
    "input_schema": {
        "type": "object",
        "properties": {"path": {"type": "string"}},
        "required": ["path"],
    },
}
```

The `properties` object lists each argument and its type, and `required` names the ones that must be present. A property can also carry its own `description`, such as an example path. Pass the dict in the `tools` list of your request. Your code executes the call and returns the result.